Moving from a research preview token to a connect token changes which network rule applies to an MCP tunnel in Claude Enterprise. The old token works wherever it's used, as far as the organization's address restrictions go. A connect token is covered by those restrictions, so the install that uses it must have its own entry. The setting in question is the organization's IP allowlist, and it should be reviewed before the migration starts.